Token counts alone do not show whether a model upgrade on the Claude Platform saved money, because the price of those tokens can fall too. Anthropic's SWE-bench Pro upgrade runs include two such cases. In the frontier tier, a lower charge for cache reads (prompt tokens served from the prompt cache) explained most of what Claude Fable 5.1 saved. In the other case, tokens per task went up but a lower per-token price outweighed the increase: the move from Claude Sonnet 4.6 to Claude Sonnet 5.